**Design note: a PHP webhook endpoint that collects session files**

This note describes an endpoint that receives Claude Managed Agents webhooks and then saves a file from a session, built on the Claude PHP SDK.

**Verification comes first.** The SDK method `$client->beta->webhooks->unwrap` takes the raw request body, read from `php://input`, and the request headers from `getallheaders()`. It checks the signature against `ANTHROPIC_WEBHOOK_SIGNING_KEY`. On success it returns the typed event, and otherwise it throws `Anthropic\Core\Exceptions\WebhookException`. The endpoint catches that exception and stops, so later steps run only for verified requests.

**File collection follows.** A session's files are reached through the beta files methods. The list call is scoped to a session by passing its ID as `scopeID`, along with the `managed-agents-2026-04-01` beta in `betas`. Each listed entry has an `id` that `download` accepts.

```php
use Anthropic\Client;
use Anthropic\Core\Exceptions\WebhookException;

$client = new Client();

try {
    $event = $client->beta->webhooks->unwrap(
        file_get_contents('php://input'),
        getallheaders(),
    );
} catch (WebhookException $e) {
    http_response_code(400);
    exit;
}

$files = $client->beta->files->list(
    scopeID: 'sesn_abc123',
    betas: ['managed-agents-2026-04-01'],
);
$content = $client->beta->files->download($files->data[0]->id);
file_put_contents('output.txt', $content);
```

The session ID `sesn_abc123` is a placeholder for the session that the application is tracking, and the 400 status is this endpoint's own choice. The sketch saves only the first file in `data`. The real handler would inspect `$event` to decide whether collecting files is appropriate, and would choose which file IDs to download.